**Does an older API version keep `top_p` and friends working?**

*We're on a Messages API version from before `2026-10-21`, so our `temperature`, `top_p` and `top_k` settings are safe, right?*

Not on every model. On API versions earlier than `2026-10-21`, Claude 4.7 and later models, along with Claude Mythos Preview, can return a 400 error when a Messages API request includes `temperature`, `top_p` or `top_k`. Staying on the older version therefore doesn't protect requests to those models. From version `2026-10-21` onward the rule widens, and sending any of the three returns a 400 on every model. The recommended approach is to leave these parameters out of your requests and guide Claude with prompting.